An insurance-quote bot belongs to a company that holds an existing Priority Tier commitment on the Claude API, which reserves prioritized capacity in tokens per minute. Its developer notices that some responses were served with priority and others were not, although the calls look identical.

Anthropic decides the tier per request. A request is assigned to Priority Tier when the organization has sufficient Priority Tier capacity in input tokens per minute and sufficient capacity in output tokens per minute. Otherwise the request proceeds at standard tier, the default, best-effort tier. So when a burst of long quotes uses up the output allowance, later calls continue on standard. The developer can read `usage.service_tier` in each Messages API response to see the outcome. Service tiers are legacy, and commitments can no longer be purchased.